# Troubleshooting: sessions compact early although the deployment accepts 1M tokens

**Product:** Claude Desktop on third-party (3P)

**Symptom.** Long conversations on a gateway routing alias are compacted to stay within 200K tokens, yet your deployment accepts 1M-token requests for the model.

**Cause.** A session compacts to fit the context window that it assumes for the model, even when the provider accepts more. For an unrecognized ID without `behavesAs`, or a model without a native 1M window, the assumed window is 200K tokens.

**Fix.** Declare the larger window on the model's `inferenceModels` entry. The fields depend on the model:

- For an alias of a Claude model with a native 1M window, such as Claude Sonnet 5, set `behavesAs` to that model's ID (Claude Desktop 4.29.0 or later). New sessions on the alias assume that model's window.
- For any other model served with a 1M window, set both `supports1m` and `prefer1m`. New chats, tasks, and Code sessions then request the 1M window.

```json
{
  "inferenceModels": [
    { "name": "acme-claude-sonnet", "behavesAs": "claude-sonnet-5" },
    { "name": "acme-claude-large", "supports1m": true, "prefer1m": true }
  ]
}
```

Users must relaunch Claude Desktop and start a new session. The new session on either alias goes past 200K tokens without compacting.

**Still compacting?** Check whether the entry has `supports1m` alone. In that case only sessions started on the **1M context window** entry get the larger window.

**Requests now fail at the provider?** The model accepts less than you declared, and requests beyond its real limit are rejected. Through a gateway, such a session compacts only if the gateway passes on the provider's too-long error unchanged. Declare a larger window only for a model that accepts the larger requests.